**Q: Our tutoring app keeps hour-long Claude conversations cached. I'd like a slider so students can adjust effort whenever they want. Thoughts?**

Don't wire that slider to the top-level setting. Within a cached conversation, top-level `output_config.effort` in the Messages API should stay constant, because changing it between requests can invalidate all or part of the prompt cache. What you can offer depends on your model. If it supports per-message effort, where a `system` message in `messages` sets the new level, the slider can use that and the cache is preserved. If the model lacks per-message effort and your long sessions rely on prompt caching, pick one effort level at the start and keep it. In that case, let students choose before the session begins.